A developer at an equipment repair company wants Claude to read part numbers from wiring schematics and from technicians' photos of labels. The print is tiny compared with the whole picture. She found an Anthropic example about reading charts and assumed it was irrelevant to her work.

That example, the Claude Cookbook zoom tool, fits her case. It is a tool that crops a region Claude asks for out of the full-resolution original image and returns it magnified. Charts are only the running example in the Python notebook, which uses claude-fable-5. The same pattern applies anywhere detail is small relative to the image: dense documents, diagrams, UI screenshots, schematics, scanned forms and photos of labels.

The tool is self-contained and can be lifted into any project. She sends a schematic with her question, and her code answers each zoom request with a magnified crop until Claude replies.